A first-time contributor has edited Anthropic's Terraform provider on his laptop and would like to check for breaking changes locally instead of waiting for the pull request job.

The check is `tfcompat`, kept in `tools/tfcompat` of the anthropics/terraform-provider-anthropic repository. It needs Go, Terraform 1.15.0 or later, and a second checkout of the provider, since it compares a build of the old code with a build of the new code. From the repository root he runs:

```sh
git worktree add ../old origin/main
go run -C tools/tfcompat ./cmd/tfcompat -seeds "$PWD/tools/tfcompat/seeds.json" "$PWD/../old" "$PWD"
```

The first command creates the second checkout from `origin/main` in `../old`. The second runs the tool with the repository's `seeds.json` file, passing `../old` as OLD and his working copy as NEW.